A student writing her first multi-agent script has a plan for a reviewing helper but stares at an empty file, unsure what to import or which tools to list.

For subagents in the Claude Agent SDK (separate agent instances that a main agent spawns), Python code imports `query`, `ClaudeAgentOptions` and `AgentDefinition` from `claude_agent_sdk`. Claude invokes subagents through the Agent tool, and working examples list `"Agent"` among the allowed tools.

```python
import asyncio
from claude_agent_sdk import query, ClaudeAgentOptions, AgentDefinition

async def main():
    async for message in query(
        prompt="Use the code-reviewer agent to review this codebase",
        options=ClaudeAgentOptions(
            allowed_tools=["Read", "Grep", "Glob", "Agent"],
            agents={
                "code-reviewer": AgentDefinition(
                    description="Expert code reviewer.",
                    prompt="Analyze code quality and suggest improvements.",
                    tools=["Read", "Glob", "Grep"],
                )
            },
        ),
    ):
        if hasattr(message, "result"):
            print(message.result)

asyncio.run(main())
```

In TypeScript, she would import `query` and `type AgentDefinition` from `@anthropic-ai/claude-agent-sdk` and name the option `allowedTools`.